Claude Tag session transcripts in the Compliance API (Claude Enterprise only) have no default retention period. They are deleted when the channel is removed from Claude Tag (apart from what a channel removal leaves), when the channel is deleted in Slack, when the Slack workspace or Enterprise Grid is disconnected, or when the Slack app is uninstalled from a workspace. Removing the organization-wide installation from an Enterprise Grid does not delete them. Export any transcript you must keep before removing a channel or disconnecting a workspace.